Deferring a tool's loading, restricting who may call it, or turning on strict mode are options you can't apply to every entry in `tools` on the Claude Messages API. One entry rejects `defer_loading`, `allowed_callers`, `strict`, `eager_input_streaming` and similar optional properties with a 400 error. It does take `cache_control`, as well as its own optional `max_wait_seconds`. That entry is the wait tool of async tools (`"type": "wait_20261101"`, `"name": "wait"`), which lets Claude Opus 4.8 and newer models pause until a slow call's result is ready.